**Forum thread: "My Managed Agents run pauses on a tool call. Can I just approve everything?"**

*Question.* I copied a Go toolset for Claude Managed Agents (beta, under `client.Beta`). Sometimes a tool call sits waiting, and the job runs overnight. Should my loop answer `allow` every time? Also, why are the web tools disabled?

```go
Tools: []anthropic.BetaAgentNewParamsToolUnion{{
    OfAgentToolset20260401: &anthropic.BetaManagedAgentsAgentToolset20260401Params{
        DefaultConfig: anthropic.BetaManagedAgentsAgentToolsetDefaultConfigParams{
            PermissionPolicy: anthropic.BetaManagedAgentsAgentToolsetDefaultConfigParamsPermissionPolicyUnion{
                OfAuto: &anthropic.BetaManagedAgentsAutoPolicyParam{},
            },
        },
        Configs: []anthropic.BetaManagedAgentsAgentToolConfigParamsUnion{
            {OfWebFetch: &anthropic.BetaManagedAgentsWebFetchToolConfigParams{Enabled: anthropic.Bool(false)}},
            {OfWebSearch: &anthropic.BetaManagedAgentsWebSearchToolConfigParams{Enabled: anthropic.Bool(false)}},
        },
    },
}},
```

*Accepted answer.* The pause comes from your `OfAuto` line. The struct it points to is empty, yet setting that pointer is what selects the `auto` permission policy, which needs Go SDK 1.72.0 or newer. Under `auto`, a call can be held until your application approves or rejects it, so the loop that reads the session's events needs code that replies.

Do not approve across the board: `allow` must never be the automatic reply to every held call. Since no person watches your overnight job, reply `deny`.

On the web question, each of the two tools has its own `enabled` switch, one for `web_fetch` and one for `web_search`. Set one to true only if the job, as it was described to you, needs the web. A general-purpose or open-ended job leaves both off, and you tell whoever asked for the agent how to switch them on. What you pasted is the whole pattern for `auto` permissions with no web access, so nothing is missing from it.